`request-id` is the name of the header that holds the request ID on Claude Models on Google Cloud (Anthropic managed), the offering where Anthropic runs the Claude API and you reach it through your Google Cloud project. The header comes back with successful responses, so code that needs the ID reads it from the headers of the response.